# Worked example: when three idle remote Code sessions are deleted

An organization runs Claude Desktop on third-party (3P), version 18.19841.0 or later, with `codeSessionRetentionDays` set to `30` and `codeSessionRetentionIncludeSshAndWsl` set to `true`. The second key makes the retention period cover Code sessions on SSH hosts and in WSL. A developer has three such sessions, all idle.

**Session A: pinned, on a connected SSH host, no known work.** It is due at 37 idle days, the period plus 7. The app ends the session's Claude Code process, because it knows of no work there, and any work that the app can't see ends too. Then it deletes the session and its device copy of the conversation, despite the pin. The developer need not have opened anything for the host to be connected: at startup, the app reconnects to the most recently used hosts, however long ago they were used.

**Session B: on an SSH host, with a background command that the app knows of.** The command delays deletion, as would a known scheduled task or a message waiting to be sent. The delay usually runs to the period plus 37 days, here 67 idle days, and then the app deletes the session anyway. If the host is connected at that point, the app first ends the process, which stops the background command.

**Session C: in WSL, with a Claude Code process still running.** The app doesn't end processes in WSL, so deletion is delayed in the same way, usually to day 67. The process can keep running in the distribution afterward.

At a delayed deletion, waiting messages and unsaved edits are lost. Had any session already been idle for 37 days when the key reached the device, the first pass, which can come within minutes, would have treated it as due.